**My cost estimate for a Claude Managed Agents session only adds up tokens. Am I missing anything?**

You're missing session runtime. The platform's list cost for a Claude Managed Agents session is tokens, priced with prompt caching, plus the runtime of the session. Runtime can be a small share: in Anthropic's defect-search benchmark, it was under 0.2% of a run's cost for Claude Fable 5.2 working alone.

Check the cache duration in your token estimate as well. A cache write is the charge for storing prompt content in the cache, and writes with the 1-hour duration cost more than 5-minute writes. An estimate that prices every write at the 5-minute rate will come out low for a session that used the 1-hour duration.